**`tools` must keep listing a tool that ran async**

`tools` carries your tool definitions in each Claude Messages API request. Once you have answered a call to one of those tools asynchronously, meaning with a `tool_result` whose `status` is `"running"`, its definition belongs in every later request of that conversation. The end of the call doesn't lift the requirement. A request that leaves the definition out returns a 400 error.